Dana runs a small catering business and hadn't opened Claude for months. While tidying up her online accounts, she decided to get rid of it, figuring she could ask for it back later if she wanted her old menu drafts again.

That assumption is wrong. Deleting a Claude account is permanent. Once it is gone, Dana loses access to her conversations, her projects, her account information and any other saved data, and the account can't be recovered afterward.

If the menu drafts matter to her, she should export her Claude data on web or desktop first. Only after that should she go ahead with the deletion, because there is no way to bring the account back once it is deleted.